**Some of my customers only book once a year. Would the review-reputation skill's quiet-customer list wrongly show them as gone?**

In the skill's example report, annual customers are not on that list. The review-reputation skill, from Anthropic's small-business plugin, measures each customer there against a personal rhythm, defined as that customer's own median gap between jobs. The table for the sample business Okonkwo Mechanical is ranked by lifetime spend and shows the normal rhythm, the current gap, lifetime spend and a note:

| Customer | Normal | Current gap | Lifetime | Note |
|---|---|---|---|---|
| Dana R. | 3 months | 7 months | USD 9,140 | Left the Jul 12 one-star |
| M. Alvarez | 6 weeks | 5 months | USD 4,300 | Last job was a reschedule |
| Bellhaven Apts | 4 months | 9 months | USD 3,880 | No complaint on file |